Only the certificate of the egress gateway's certificate authority goes to the `cma-server` namespace, as `ca.crt` in a configmap. The `cma` namespace of self-hosted Claude Managed Agents on Kubernetes gets certificate and key in a TLS secret. Both objects are called `cma-egress-ca`. Erase the local `egress-ca.key` afterward, because its holder can pose as any website to sandboxes. Each namespace also needs the same random gateway key, stored in `cma-egress-gateway-key`:

```bash
GATEWAY_KEY=$(openssl rand -hex 32)
printf %s "$GATEWAY_KEY" | kubectl -n cma create secret generic cma-egress-gateway-key --from-file=gateway-key=/dev/stdin
printf %s "$GATEWAY_KEY" | kubectl -n cma-server create secret generic cma-egress-gateway-key --from-file=gateway-key=/dev/stdin
unset GATEWAY_KEY
```